A new name shows up among a Claude Enterprise organization's members in the Admin API, yet no invite for that address reads as `accepted`. That is not necessarily an error, because invites are not the sole entry route. In organizations that have configured it, single sign-on also lets a person become a member.